# How far a Claude Code credential revocation reaches

The Claude Compliance API lists an organization's activities at `GET /v1/compliance/activities`. When a Claude Code credential is revoked, the feed gains an activity of type `claude_code_credential_revoked` (schema name `ClaudeCodeCredentialRevoked`). Four kinds of credential are covered: runner pool keys, agent proxy keys, runner tokens and session tokens. The credential itself is never written into the activity.

Claude Code credentials can be delegated from one another, so a single revocation may remove more than one. The clearest case is the runner pool key: revoking it also revokes every runner token and every session token delegated from it.

Two optional fields tell apart the ways of revoking by credential identifier:

| Field | The named credential | Credentials delegated from it |
|---|---|---|
| `jti` | revoked | revoked |
| `delegating_jti` | not revoked | revoked |

`jti` is the revoked credential's unique identifier, recorded in canonical form. `delegating_jti` marks a chain revoke, which removes everything delegated from a credential but does not revoke that credential.

Every such activity also has a required `credential_type`, whose value is `agent_proxy_key`, `runner_pool_key`, `runner_token`, `session_token` or `unspecified`. It names the kind of credential that the revoked target identifies, when that is known. It is not an inventory of what was revoked. A subject-targeted revocation, meaning one aimed at something like a runner, pool or session, cascades to every credential delegated from the target whatever its kind, and `credential_type` still describes only the target.